# Where to set it: delivery channels for three Claude Desktop on 3P keys

Most managed-configuration keys in Claude Desktop on 3P (third-party deployments) can be set in an MDM profile or the local configuration file, or returned from a bootstrap server. Three keys need a more careful choice.

**To run only preinstalled programs on SSH hosts,** deliver `sshHostProgramsPreinstalled` (since 6.6395.0) through device management. A bootstrap server's value is ignored and the Admin Console does not have the key. Plan the rollout: a change in either direction interrupts work, placing the key in Windows machine policy hides all user policy, and a device that cannot read any device policy may still upload the app's programs to the host.

**To allow Code sessions in WSL,** use an MDM profile and nothing else. `disableWslSessions` (since 1.19367.0) is MDM profile only, which rules out the local configuration file as well as a bootstrap server and the Admin Console. It blocks Code inside WSL, where Windows endpoint policy does not reach, and unset means blocked on managed devices. A device with any managed configuration allows WSL sessions only when the value is a machine-wide `false` in `HKLM`.

**To keep users on Claude Code's corporate launcher,** set `claudeCodeProcessWrapperEnabled` (since 2.7032.0) in two places: the MDM profile and any bootstrap server that the profile names. If the profile holds more than app-behavior keys, it also needs `disableDeploymentModeChooser`. Prepare the launcher itself first. It should supply a credential such as `ANTHROPIC_AUTH_TOKEN`, and it should keep `ANTHROPIC_BASE_URL` or set your gateway's URL, since replies can fail otherwise.